**Q: My company keeps its business data in freee. Is there some way to get Claude working with that data?**

Yes. The Claude marketplace lists a plugin called freee, at claude.com/marketplace/plugins/freee-connector, which connects freee's products to Claude. Its English tagline is "Draft, register, and analyze data across freee products," and those three verbs cover what it is for: preparing draft data, registering data in freee, and analyzing data that is already there. According to the listing, you do this through natural conversation, describing to Claude what you need. The listing page has an "Add to Claude" link. It also advises using plugins only from developers you trust, since Anthropic does not control which tools developers make available.